A print shop's imposition software only opens files from a local folder. The shop's C# helper has the ID of a CSV on Claude Platform and must leave a copy on the hard drive as `output.csv`. The developer's first draft gathered the data into a buffer by hand.

Streaming the Claude Files API response to disk is shorter. In the Anthropic C# SDK, `client.Files.Download` returns an `HttpResponse`; `ReadAsStream()` exposes its body; `File.Create` opens the destination; and `CopyToAsync` moves the bytes across. The `using` and `await using` declarations dispose of the response and both streams.

```csharp
using System.IO;
using Anthropic;

AnthropicClient client = new();

using var download = await client.Files.Download("file_011CNha8iCJcU1wXNR6q4V8w");
await using Stream body = await download.ReadAsStream();
await using FileStream target = File.Create("output.csv");
await body.CopyToAsync(target);
```

The Files API is out of beta, so no header is added. SDK 12.41.0 or later is required.